**Q: I've used plenty of paged APIs, so I tried `page=2` on the Bedrock agents list. How is paging really meant to work here, and how do I know when to stop?**

The `page` parameter isn't a page number. List Agents for Claude Managed Agents on Amazon Bedrock (`GET /anthropic/v1/agents`, beta) uses an opaque cursor, meaning a token that you pass back as received. Each response may contain a `next_page` string that starts with `page_` and matches `^page_[A-Za-z0-9_-]+$`. Send that value as the `page` query parameter of your next request.

Stop when no cursor comes back. On the last page, `next_page` is either null or omitted from the response, so your loop should treat both a null value and a missing key as the end of the results.